Whatever Claude asks for, a florist's delivery-booking executor passes straight to the mouse, instantly and without a record. When an order goes wrong, nobody can say why. With Claude's computer use tool the application runs every action itself, so three safeguards belong in its code, shown in Python.

Check that a requested action is safe and valid before running it:

```python
display_width, display_height = 1024, 768

def validate_action(action_type, params):
    if action_type == "left_click" and "coordinate" in params:
        x, y = params["coordinate"]
        if not (0 <= x < display_width and 0 <= y < display_height):
            return False, "Coordinates out of bounds"
    return True, None
```

Pause briefly afterward, for example `time.sleep(0.5)` after a click, because some applications need time to update their interface. Finally, log every action for troubleshooting:

```python
logging.info(f"Action: {action_type}, Params: {params}, Result: {result}")
```